Paxton Legal Research sets an order of steps for people who are new to Paxton. They get started at https://app.paxton.ai/sign-up, and they connect the connector to Claude after their account has legal research access. One further step can apply on the Claude side: Claude workspace administrators may need to enable the connector.